**Q: The example passes "plastic-free" as a key feature, so the workers all see it, right? Then why does the output mention plastic?**

The templates never include it. The Claude Cookbook orchestrator-workers tutorial (Python, December 19, 2024) passes this argument to `orchestrator.process()`:

```python
context={
    "target_audience": "environmentally conscious millennials",
    "key_features": ["plastic-free", "insulated", "lifetime warranty"],
},
```

The context goes into prompt formatting as `**context`, but neither `ORCHESTRATOR_PROMPT` (for the planning LLM) nor `WORKER_PROMPT` (for the LLMs that write each variation) has a `{key_features}` or `{target_audience}` placeholder. The first uses only `{task}`, and the second uses `{original_task}`, `{task_type}` and `{task_description}`. In the sample run, the lifestyle worker described a bottle of recycled ocean-bound plastic, and the technical worker specified a recycled polypropylene cap, despite "plastic-free" being listed.